**Incident review: a Go migration agent lost track of its work with no errors logged**

*System.* A Go service runs a database migration agent on Claude Opus 5.6 (`claude-opus-5-6`) through the Messages API at the `max` effort level. It uses threshold compaction (beta), enabled by the `compact_20260112` edit, so the API summarizes older context once input tokens reach a threshold.

*Symptom.* During long jobs the conversation history ended up with a summary that stopped short. Every API call had succeeded.

*What was ruled out.* We first looked for a failed summarization call and found none, because none exists. Threshold compaction happens inside an ordinary request: the API summarizes partway through and then carries on with the response. Four steps belong to the server: detecting the trigger, summarizing, creating the `compaction` block that holds the summary, and continuing the response. The client has one step, appending the response to its messages for the next request, and our code did that correctly.

*Cause.* `MaxTokens` was 8,000. That limit caps the summary too, and when it is too low the summary can be cut off or missing while the API returns no error. The field is `MaxTokens` in Go and C#, `maxTokens` in Java and PHP, and `max_tokens` in the Python SDK.

*Fix.* For Claude Opus 5.6 at `xhigh` or `max` effort, the limit should be at least 64,000 and the response should be streamed. We raised `MaxTokens` to 64,000 and switched the request to streaming.